MCP tool descriptions and server instructions have a length limit in Claude Code, and two releases changed it. Version 2.1.296 doubled the default from 2,048 to 4,096 characters, covering the tool descriptions sent up front and the instructions an MCP server supplies. Version 2.1.299 added an exception: text from Anthropic's first-party MCP servers at `api.anthropic.com` reaches Claude in full and is no longer cut at 4,096 characters.